`thread` on a Messages API request can keep server-side fallback models from running when the model is Claude Opus 5.6 or Claude Sonnet 5.6. On such a message thread (beta, header `message-threads-2026-08-12`), the API might skip the models configured in `fallbacks`, raise no error and return the refusal. To have them tried, send the full conversation in a request without `thread`. If the loop runs through a tool runner that uses a thread, turn the thread off there.